# Design Review Minutes: Adding Claude's Web Fetch Tool to an Inbox Assistant

**Proposal.** The assistant reads messages from outside senders. The proposer wanted it to open linked pages with web fetch, a stable Claude Platform tool that retrieves the full content of webpages and PDFs at specific URLs and brings it into Claude's context.

**Item 1: fit and risk.** Reading a known page in full is what the tool is for. The reviewer noted that outside mail is untrusted input, and that enabling web fetch where Claude processes untrusted input alongside sensitive data poses a data exfiltration risk. The tool belongs only in trusted environments or with non-sensitive data.

**Item 2: whether a fetch cap is enough.** The proposer suggested `max_uses`, which limits the number of fetches in a turn. Two gaps were recorded. Web fetch in Managed Agents has no `max_uses`. And with Resumable Messages, which are in beta, a turn resumed with a resumption token can go past the cap.

**Item 3: product choice.** The prototype ran on Managed Agents, where web fetch is on by default in the agent toolset and `citations` and `cache_control` are also unavailable. On the Messages API, the tool is present only when a `web_fetch` entry is added to the request's `tools`.

**Item 4: other measures.** `allowed_domains` restricts fetching to known safe domains. `url_sources` stops client-side tool results, the outputs of tools that the application runs itself, from counting as a source of fetchable URLs. Disabling web fetch entirely is also an option.

**Actions.**

- Rebuild on the Messages API so that `max_uses` is available.
- Set `allowed_domains` to the short list of vendor sites that the assistant needs.
- Leave `web_fetch` out of `tools` on any request that includes sensitive data.